A friend at another company sent over upgrade notes, and the systems manager of a public library network plans to follow them for the connection between Claude and the branch inventory.

Borrowed notes are risky. The steps for moving an MCP tunnel in Claude Enterprise to the current release depend on what the tunnel runs now, and the wrong steps can cut it off.

The first question is whether migration is needed at all: it is when the tunnel doesn't run a supported release, or when it needs a later one. The starting point is shown on the tunnel's page in **Organization settings > Tunnels** (https://claude.ai/admin-settings/tunnels). The manager looks there for a **Connect tokens** section, a banner, a **Beta** badge and a **Beta token**. Those signs lead to an ordinary upgrade, an alpha-release upgrade, a replacement tunnel or a request for access.